**Our agent uses a memory store and a few custom tools. Can we move it to the Kubernetes Helm chart for Claude Managed Agents as is?**

Not as is, because only one of those two features is supported. The sandbox pods that the `cma-sandboxes` Helm chart starts for Claude Managed Agents (beta) run the `ant` CLI worker. These pods support memory stores with the default sync settings, so that part carries over if you use the defaults.

Custom tools are the obstacle: the chart's sandbox pods don't support them. An agent that depends on custom tools doesn't fit this chart, so check for that dependency before you prepare the cluster.